Screenwriters spend whole afternoons reworking a script with a Claude-based story consultant. The developer tracks remaining room by counting the words visible in the chat, yet sessions fill up sooner than that meter predicts.

On the Claude API, thinking counts against the context window, and the visible text understates it. Output tokens count the full thinking, while the response shows only a summary or nothing. The field `usage.output_tokens_details.thinking_tokens` reports the share that went to thinking.

Long sessions raise a second point: which thinking blocks from earlier turns are kept depends on the model, so an estimate made for one model may not suit another. Anthropic's Thinking context and caching reference says which blocks each model keeps and how thinking is counted.

Trimming blocks by hand is risky. Editing, reordering or dropping a thinking block from a run of blocks in any assistant turn returns a 400 error.